**I've supervised associates for years and I check cites in order of how much I distrust them. It sounds like Anthropic's litigation-legal plugin sorts its citations in a similar way, by where they came from. Have I got that right?**

You have. The Litigation Counsel Plugin tiers its citations so that verification time goes where it matters. A citation retrieved through one of its research connectors, which are CourtListener, Trellis, Everlaw and Aurora, is tagged with its source and can be traced back. A citation that came from the model's knowledge or from web search is tagged `[verify]` or `[verify-pinpoint]` instead, and it should be checked against a primary source before anyone relies on it.